skills.sh, the agent-skill registry built by Vercel's Chief of Software Andrew Qu, was designed around the idea of skills as "a kind of mutable knowledge." Anthropic asked Qu whether LLMs starting to author and improve skills themselves changes what such a registry is for. He said he did not think so. In his view, model-authored and model-improved skills are in line with how he designed skills.sh from day one, since he always imagined skills as something that changes.